Can this step be reversed? That is the question to ask before a Claude API application does anything with a tool input that is only partly written. Rendering the text of an email in a preview pane is reversible, while sending the email is not, so only the first belongs in the early phase. The input may also end up as invalid JSON, to be dealt with before the tool is run. This undo-only rule applies to eager input streaming, the feature for user-defined tools documented as fine-grained tool streaming.